**Claude Desktop 3P, disable memory: which setting, and is there a minimum version?**

Add `mcp__memory` to `disabledBuiltinTools`. An admin of Claude Desktop on third-party (3P), meaning Claude Desktop with its inference sent through a provider that the organization configures, makes that entry to turn off Claude's memory outside Code. The entry works in version 19.9903.0 and later of Claude Desktop on third-party (3P), so confirm that your installs are on 19.9903.0 or a newer version before relying on it. The name has two underscores between `mcp` and `memory`. Anthropic announced this control on Dec 10, 2026.